**First week with Claude Managed Agents, and I've built exactly one agent. Do I have to create helper agents or pick an advisor model before I can try dynamic workflows?**

One agent is enough. Dynamic workflows let your agent write a program that runs many agents in phases, and they require neither a roster (the optional list of delegates in `subagents.predefined_agents`) nor an advisor (a model the agent consults mid-turn). The workflow can define the agents it needs, provided `workflows.inline_agents` is enabled, and it is enabled by default. In Python, this is sufficient on `client.beta.agents.create()`:

```python
multiagent={"type": "multiagent_20261001", "workflows": {"type": "enabled"}}
```

Workflows also operate next to a roster and an advisor, should you add those later. The `multiagent_20261001` type is part of the beta and isn't accepted on Amazon Bedrock.